The Creative Value Lens is the first analytical tool taught in AI Fluency for Creative Work, a course on Claude Academy. It sorts the value of creative work into three kinds, named Creative Expression, Human Connection and Distinctiveness. A 10-minute video lesson introduces the lens, examines each of the three dimensions, looks at how they interact, and considers how authenticity relates to the value of creative work.